`restart` is an input field that Claude can set on a `tool_use` block from the Claude API bash tool. When it is set, Anthropic's example Python handler runs no command and restarts the session instead:

```python
if content.input.get("restart"):
    bash_session.restart()
    result = "Bash session restarted"
```

The string "Bash session restarted" becomes the tool result. `bash_session` is the object holding the persistent shell, and its method works in three steps, killing the process, waiting for it, and launching a new shell:

```python
def restart(self):
    self.process.kill()
    self.process.wait()
    self.__init__()
```